Adalat AI is a legal-tech nonprofit based in India that builds justice technology for courts across India and the Global South. It supports judges and court staff with real-time multilingual speech-to-text and AI-powered translation, both running on Adalat's own models. Its co-founders include Utkarsh Saxena, who serves as CEO, and Arghya Bhattacharya, who serves as CTO. Anthropic published a customer case study on the organization's use of Claude.